**Where security fixes that need key replacement are recorded**

Certain security fixes in self-hosted Claude Managed Agents ask the operator to replace keys. A team going from 0.17.0 to 0.20.0 should check the entry of each release after 0.17.0 for such fixes and for less common changes. For the upgrade steps themselves, the team follows Anthropic's upgrade guide rather than the procedure given with those entries. The entries are in `CHANGELOG.md`, inside the new release's archive.